**Updating a published connector's icon, tagline, or company website**

After a remote MCP server is published in the Claude connector directory, its author may need a new icon, a revised tagline or description, different categories, or a corrected support contact. The same goes for tool and prompt names, links to documentation and the privacy policy, and the company's name and website. All of these fields can be changed directly, and the changes then go through review. The place to make them is the listing's submission detail page in the developer portal dashboard at claude.ai/directory/manage.